**I took the archived subagent out of my agent and unpaused the schedule, yet it failed again. Which step did I skip?**

The middle one. A Claude Managed Agents scheduled deployment (beta) keeps the agent version it already has, and that version still references the archived subagent. Recovery from an archived subagent, or from a retiring or retired model, has three steps:

1. Update the agent: remove or replace the subagent, or make the agent changes needed for the retired model.
2. Update the deployment, passing the same agent ID again in `agent` (`Agent` in C# and Go), which moves it to the latest version.
3. Unpause the deployment if it is paused.

Steps 2 and 3 in the Python SDK:

```python
client.beta.deployments.update(deployment.id, agent="agent_01ghi789")
client.beta.deployments.unpause(deployment.id)
```